**Q: Am I right that the 30-day review in Anthropic's hiring-screener skill reuses the hiring criteria instead of a new set of standards?**

Yes. At the day-30 checkpoint, the hiring-screener skill in Anthropic's Small Business plugin calls for an honest read on fit against the rubric that got the person hired. The criteria are the same ones, but now there is evidence from actual work to judge them by. The skill's onboarding reference calls day 30 the moment to address a mismatch. It also claims that most small and medium businesses skip this moment and then regret it at month six.